On a sticky note beside his monitor, Luis keeps the numbered checklist he follows whenever the school library's catalog server stalls. At Anthropic's Agent SDK workshop he would like his agent to have that checklist available, and he nearly pastes it in as one long paragraph.

The freeform breakout has a specific home for procedures like this. The `ops` tool category uses `runbooks.json`, where a runbook is a written procedure stored in this shape:

```json
[{"id": "RB-...", "title": "...", "summary": "...", "steps": ["...", "..."]}]
```

Runbook IDs begin with the prefix `RB-`, and `steps` is an array of strings. Luis gives the checklist an `RB-` ID, a `title` and a brief `summary`, then enters each numbered line as its own string in `steps`. He saves the file in `02-breakouts/freeform/data` with `services.json` and `alerts.json`.